**Q: We run a mix of older and newer MCP clients and servers. Will anything break when only one side supports the Skills Extension?**

Mixed deployments keep working, because SEP-2640, the MCP Skills Extension proposal (created 2026-04-23), is backward compatible in both directions. The extension serves Agent Skills by exposing each file in a skill directory as an MCP resource, conventionally under the `skill://` URI scheme.

A server that does not implement the extension simply exposes no `skill://` resources, and existing clients are unaffected. A client that does not implement the extension and connects to a server that does will see the `skill://` resources as ordinary resources, which is exactly what they are. A client that predates the extension also never issues `skills/list` or `skills/get`.